An agent that sorts every incoming support ticket has no single user behind it, so no user's token naturally belongs to it. An agent that reads one person's inbox is different: it acts for that person, and Claude Managed Agents handles it by keeping that user's token in a vault. For the ticket-sorting kind, the agent can reach the OAuth-protected MCP server as itself. The feature that allows this is the workload authorization grant (WAG), available on the Claude API as a beta that you must request.